Someone who moves among several AI tools, such as Cursor, Gemini, Devin, Muse, Hermes, OpenClaw, Grok, ChatGPT and Claude, may want each one to work from the same memory and context. Keeping that information synchronized across those nine tools, and across other AI tools the person uses, is what the Claude marketplace listing claims for the Jetpost plugin, which it describes as an inbox shared by a user, a team and their AI.